**Q: We have Legacy ZDR. I thought accepting the platform terms would enable ZDR just for the one workspace I pick. Does our Default Workspace stay as it is?**

No, the reach is wider than one workspace. With Legacy ZDR (zero data retention), accepting the Platform Zero Data Retention terms in the Verification Portal gives your workspaces ZDR access to the Claude models that the terms cover. Once that access is on, it applies to every workspace lacking 30-day retention in the organization that serves your end customers. The Default Workspace is included.

That makes the order of setup matter. End customers who aren't eligible for ZDR need their own workspace with 30-day retention, and it must be ready before you send their requests to the covered models.